**Group and project access tokens in the Claude Tag GitLab connector**

GitLab group access tokens and project access tokens are accepted in the same token field of the Claude Tag GitLab connector as a personal access token. Each is scoped to its single group or project, and Claude's activity then appears under a bot name that GitLab generates. A service account is the recommended approach, since one token covers every group the account joins and the organization names the identity on comments and issues.